Will the monitoring tool understand Claude's data, or will someone have to relabel every field? The operations lead for a hotel concierge bot asks this before approving any tracing work, having relabeled fields by hand for another service.

For OpenTelemetry tracing on Claude Platform, the answer depends on one check. The Claude API and the Anthropic SDK both emit spans, each one a step such as a model request or a tool use, and they use attributes from the OpenTelemetry GenAI semantic conventions. An observability platform that supports those conventions can recognize the spans without extra setup.

So the lead should confirm that the hotel's platform supports the GenAI semantic conventions; the no-setup benefit holds for platforms that do. The conventions are published at https://github.com/open-telemetry/semantic-conventions-genai, and Claude's span reference lists the spans and their attributes.